`issuer_id`, `target`, `workspace_id`, `oauth_scope`, `name` and `token_lifetime_seconds` accompany `match` in this Anthropic federation rule for a SPIFFE workload calling the Claude API. `token_lifetime_seconds` sets the lifetime of the Anthropic access token returned by the exchange, which the SDK refreshes automatically. It does not apply to the JWT-SVID, the workload's identity token.

```json
{
  "name": "spire-inference-worker",
  "issuer_id": "fdis_...",
  "match": {
    "subject_prefix": "spiffe://prod.example.com/ns/inference/sa/worker",
    "audience": "https://api.anthropic.com"
  },
  "target": {
    "type": "service_account",
    "service_account_id": "svac_..."
  },
  "workspace_id": "wrkspc_...",
  "oauth_scope": "workspace:developer",
  "token_lifetime_seconds": 600
}
```